Lin is writing onboarding notes for junior developers and wants to describe what happens when a question typed in a browser reaches Claude Code. She types "what's in my working directory?" and follows its path.

She is using fakechat, the localhost demo channel. Channels, in research preview, are MCP servers that push events into a running Claude Code session. Her terminal shows the message as an inbound channel line:

```text
← fakechat · web: what's in my working directory?
```

The model receives the same message as a `<channel source="plugin:fakechat:fakechat">` event, where the `source` value is the plugin's scoped server name. Claude reads it, does the work, and calls fakechat's `reply` tool. Claude Code may ask for permission for the first reply, and Lin approves it. The answer shows up in the chat UI at `http://localhost:8787`, while the terminal shows the tool call and a confirmation without the reply text.